**Four regulatory-legal commands compared**

The regulatory-legal plugin in Anthropic's claude-for-legal repository presents four commands to a newly configured user as the concrete things it does best. Each one answers a different question.

| Command | Question it answers | What it shows |
|---|---|---|
| `/regulatory-legal:reg-feed-watcher` | What is new in the regulatory feeds? | A filtered digest of rulemaking, guidance and enforcement against the watchlist |
| `/regulatory-legal:policy-diff` | What does this change mean for our policies? | Which internal policies a new rule impacts and what needs updating |
| `/regulatory-legal:gaps` | What is still open? | Items flagged and not yet closed across the portfolio, with owner and deadline |
| `/regulatory-legal:comments` | Should we file a comment, and by when? | Open NPRM comment periods, their deadlines and a decision log on whether to file |

The watchlist is the set of regulators that the user follows, and an NPRM is a proposed rule.

This list comes from the plugin's setup skill, `/regulatory-legal:cold-start-interview`, which tells Claude to ask "Want to see what I can help with?" once the config is written. The skill says the offer solves two problems at once: the cold-start problem, in which the user doesn't know what to do first, and the value-proposition problem, in which the user doesn't know what the plugin can do. It asks for a tailored, specific list and tells Claude to skip the step if the user already named a concrete first task during the interview.

Among the four, the skill recommends `/regulatory-legal:reg-feed-watcher` as the first run. Its reason is that the result shows immediately whether the feeds are calibrated to the materiality threshold, the filter that decides which developments surface and how urgently.